Cross-referencing, rather than accepting the first result found, is the rule for the search step in one of Anthropic's support workflows. The search runs systematically across five tiers: official internal sources, organizational context, team communications, external sources, and finally inferred or analogical ones. How it proceeds depends on which tools happen to be connected. These directions for Claude come from the customer-research skill, which ships in the customer-support plugin of the knowledge-work-plugins repository.